Xweather API & Maps, a plugin in the Claude marketplace, supports working with the software development kits (SDKs) for MapsGL, one of the Xweather products that it covers. Its listing names three of these SDKs: the one for JavaScript, the one for Apple platforms and the one for Android.